**Q: I'm new to the accounting software world. My understanding is that Dext is a bookkeeping automation product used by more than ten thousand firms. Is that about right?**

Yes, that matches what its Claude marketplace listing says. The listing describes Dext as a bookkeeping automation platform and states that it is used by 12,000+ accounting and bookkeeping firms. That figure is the listing's claim about the Dext platform itself, not a count of firms using the Claude connector. The connector is the read-only link that brings a firm's Dext practice data into Claude, and it requires a Dext practice account.